**Why tagging a simple Claude prompt may change little**

A developer may add angle-bracket labels around the content of a simple prompt and notice little difference in Claude's responses. That outcome is not surprising, since simple prompts might not improve dramatically from XML tags. The technique is at its most useful elsewhere, for example in separating 20 pages of sales records from the instructions to analyze them, or in keeping buggy code apart from the documentation meant to guide Claude's debugging.